**Install, build, serve: starting a freshly generated MCP App**

Confirm first that the terminal is in the app folder, since changing into it may be necessary. Then install, build, and serve in that order. Windows PowerShell separates the steps with semicolons:

```powershell
npm install; npm run build; npm run serve
```

On macOS and Linux they are chained with `&&`:

```bash
npm install && npm run build && npm run serve
```

This sequence starts an MCP App, an interactive UI application for the Model Context Protocol (MCP), generated by an AI coding agent with the `create-mcp-app` skill.